**Speed aside, what quality gains does Anthropic claim for agentic coding?**

Four outcomes are promised in Anthropic's article on the key benefits of agentic coding, the approach in which AI agents such as Claude Code carry out whole development tasks autonomously. Teams that implement it, the article claims, will have fewer production incidents, accumulate less technical debt, debug faster when issues do occur, and end up with more maintainable codebases. The article casts the agents as "quality gatekeepers" whose role is to make sure standards are met consistently, whether or not a deadline is looming and whatever the individual developer's level of experience.